Tests and production traffic may want opposite reactions when a thinking block sent back to Claude Fable 5.1, or another model with preserved thinking, no longer matches the conversation it came from. A test benefits from a hard 400 failure, while a running app can let the Claude API discard the block and answer anyway. One beta setting selects between them: `thinking.block_binding.prefix_mismatch_behavior`, with `"error"` for the failure and `"drop_block"` for the discard. Sending it requires the `thinking-binding-controls-2026-08-01` header, and a compacting application includes `compact-2026-09-04` too. Claude Sonnet 5.5 and Claude Haiku 5.5 honor it only with adaptive thinking.